A restaurant manager is filling out a long intake questionnaire before minor surgery. It asks for past diagnoses, current medicines, drug reactions, vaccines and earlier operations, and he cannot recall half of it from memory.

With the Flexpa connector for Claude, which brings his health records into one place after he authorizes access, he can ask about his clinical history in plain language. Flexpa's listing in the Claude marketplace names what that history includes: conditions, medications and prescriptions, allergies, immunizations, procedures, visits, care plans and care team. Each line of the questionnaire becomes a question about his own record, such as which procedures he has had or who is on his care team. The connector is for reviewing his own records and does not provide medical advice, so it supplies the recorded history while clinical decisions fall outside what it does.